**I've got the path for archiving my Managed Agents agent on Bedrock, but I'm lost on what comes before it. Which host am I supposed to call?**

In Anthropic's example, the request goes to a regional AWS host, `https://bedrock.$AWS_REGION.amazonaws.com`, where `$AWS_REGION` is a shell variable holding your AWS region. Joined with the path of the beta Archive Agent endpoint for Claude Managed Agents on Amazon Bedrock, the full URL is:

```
https://bedrock.$AWS_REGION.amazonaws.com/anthropic/v1/agents/$AGENT_ID/archive
```

Two variables need values: `$AWS_REGION` in the host name and `$AGENT_ID`, the unique identifier of the agent, in the path. The method is POST. The same region variable shows up again in the example's signing option, `--aws-sigv4 "aws:amz:$AWS_REGION:bedrock"`.